**Adding one field to a feature-heavy request**

An insurance-quote explainer already sends Claude API requests that combine several features. Tomasz wants to keep each customer's back-and-forth together, and his plan is to add one field to those requests and leave everything else untouched.

The feature he is reaching for is Message Threads, and the field is `thread`. It cannot be treated as a free addition, for several reasons. The `thread` field has rules of its own. Some features are unsupported with it, so each feature in the existing request has to be compared against that list. Message Threads also come with their own availability and their own data retention terms, which Tomasz should read directly instead of inferring them from other parts of the Claude API.

The Message Threads documentation on platform.claude.com covers all four: field rules, unsupported features, availability and retention.